Can a provisioning script fetch a working secret for the Claude API by calling Retrieve API Key or List API Keys? It cannot. Those Admin API endpoints expose just a partly hidden hint, which is not the value you would put in `ANTHROPIC_API_KEY`. Obtaining a Developer API key means creating one in the Claude Console, on the API keys page found at `platform.claude.com/keys/api-keys`.